An app that wants a separate stream for each webinar attendee may not get one from Zoom, because attendee streams might not be offered individually. For panelists the position is different: their audio and video streams are available in full. This distinction between the two webinar roles is recorded as a webinar note in the Zoom plugin for Claude's quickstart for Realtime Media Streams (RTMS).